**Decision guide: does YouTube Transcriber fit the job?**

Someone who wants a transcript of YouTube content while working with Claude can check the task against four questions before adding the YouTube Transcriber plugin from the Claude marketplace.

**1. Is the material a YouTube video or a YouTube playlist?**
Those are the two inputs that the plugin's listing names. YouTube Transcriber transcribes both, using what the listing calls browser-based caption extraction.

**2. Are auto-generated captions an acceptable basis for the transcript?**
The plugin includes one skill, youtube-transcriber, and its method is to extract auto-generated captions directly from the browser. The text it delivers therefore originates in those captions.

**3. Does the job have to avoid API keys, outside services or fees?**
On these points the plugin's claims are explicit. The description of youtube-transcriber reads "no API key, no external service, completely free", and the marketplace listing likewise describes the plugin as free, with no API key needed.

**4. What wording starts the skill?**
A trigger phrase is wording that the skill's description lists as a cue for it to run. For youtube-transcriber, "transcribe this video" is one of the listed phrases, so a person with a YouTube video to convert to text can use those words in the request.

If the first three answers line up with the task, the plugin's listing is at claude.com/marketplace/plugins/youtube-transcriber, where an "Add to Claude" link appears under the YouTube Transcriber name.